# Decision guide: fix it in the Claude Tag API request, or go to claude.ai?

The Claude Tag API (in beta, for organizations on a Claude Enterprise plan) lets your systems manage bundles. A bundle is a set of credentials, domain entries and instructions that Claude uses in the Slack channels or workspaces where it is attached. Several error codes mean that the next step happens in claude.ai, where people set up the same things by hand.

**Is the code `credential_read_only` or `domain_read_only`?** Go to claude.ai and edit that credential or domain entry there. A credential lets Claude call a service without seeing its secret, and a domain entry allows or blocks a host.

**Is the code `bundle_on_call` or `bundle_attachment_not_supported`?** These two concern the bundle. Open it in claude.ai and make the change there.

**Is the code `bundle_limit_exceeded`?** Your organization holds 400 bundles or more. Delete one, which is done in claude.ai. The API can delete a credential or a domain entry and can detach a bundle from a channel, but it has no request for deleting the bundle itself.

**Is the code `credential_host_restricted`?** Here you have a choice. A host that you listed for a credential is blocked by one of your bundles.

- If the credential can do without that host, omit it and send the request again.
- If the host is needed, learn the reason for the block before you alter the blocking entry. The entry may be editable with `POST /bundles/{bundle_id}/domains/{id}`, but some entries accept changes only in claude.ai.